**Limiting simultaneous calls and calls per second in an MCP Inspector load test**

Left at its defaults, an MCP Inspector load test allows up to 10 calls in flight at once and places no limit on how many start each second. To raise or lower the ceiling on simultaneous calls, pass `--load-concurrency <n>` alongside `--load`. To cap how many calls begin per second, with the starts evenly spaced and counted across all workers, pass `--load-rate <n>`.